**Malformed Tool(content) rule (Claude Code)**

"Malformed Tool(content) rule" is the label Claude Code gives a permission rule in a settings file that doesn't have one of the two accepted shapes: `Tool`, a tool name alone, or `Tool(content)`, a tool name followed by content in parentheses. A rule of the second shape must end at its closing parenthesis. Text after that parenthesis, as in `Bash(ls) x`, makes the rule malformed, and so does a missing opening or closing parenthesis. Claude Code skips such a rule.